# Forum thread: "My coordinator delegates to agents I never created"

**Question.** I use Claude Managed Agents (beta) with the `multiagent_20261001` type. My coordinator has a roster of two workers, a translator and a proofreader. It also delegates to helpers that are not on that roster. I set `subagents: {"type": "disabled"}` and now it does not use my two workers either. What am I missing? Dynamic workflows are on, and I want to keep them for large batches of pages.

**Accepted answer.** The unlisted helpers come from a default. On this type, `subagents` is enabled unless you say otherwise, and its `inline_agents` setting is enabled too. Inline agents are the ones the coordinator defines for itself.

The switch you reached for is wider than you wanted. `subagents: {"type": "disabled"}` shuts off the roster along with the self-defined agents, which is why your translator and proofreader went quiet. Undo it and disable only the inner setting, `subagents.inline_agents`.

Since you are keeping workflows, that single change is incomplete. `workflows` has an `inline_agents` setting of its own, and it needs its own list of workers. The full set for your case is:

```
subagents.inline_agents      ->  {"type": "disabled"}
workflows.inline_agents      ->  {"type": "disabled"}
workflows.predefined_agents  ->  your translator and proofreader
```

The arrows show which path gets which value. They are notation for this post and should not be pasted as a request body.

**Follow-up from the asker.** If I later turn workflows off, do I still need all three?

**Reply.** No. The two entries under `workflows` matter when workflows are on. With workflows disabled, setting `subagents.inline_agents` to `{"type": "disabled"}` is what keeps the roster working while stopping the coordinator from delegating to agents it defines itself.